**Where's the knee in Claude Fable 5.1's effort curve for long research reports?**

We currently pin `high` on everything.

**Answer:** At `medium`, judging by Anthropic's November 3, 2026 DeepResearch Bench II runs. On the 44 tasks that every setting answered and the judge fully graded, `low` effort cost $3.85 USD per task. Moving to `medium` cost $4.77 USD and added 1.9 points (95% interval 0.6 to 3.1). Going all the way to `high` cost $6.10 USD and added 2.3 points over `low` (1.3 to 3.3).

Most of the gain therefore arrived with the first step, which added $0.92 USD per task, while the second step added another $1.33 USD. Costs are model tokens at list prices.